# Worked example: escalating a Team member's Claude problem

Priya is an ordinary member of a Claude Team plan and keeps seeing an error in Claude. Daniel is an Owner of the same account.

**Step 1: Priya asks Fin.** She chats with Fin, Anthropic's AI support agent, which does not find a resolution. Her seat type, a Team member without an owner role, has no direct route to human specialists. Escalation has to come from the Primary Owner or an Owner. The same rule covers non-Admin members of a Claude Console organization, whose Console Admin can reach out for them.

**Step 2: Daniel writes the first message.** Because he is reporting for someone else, he includes three things at the start:

- Priya's work email address
- the error message, with a screenshot
- when the problem began

Supplying these up front saves a round of follow-up questions.

**Step 3: Daniel brings Priya in.** The conversation he started in the support messenger includes only him. To add Priya, he replies from the email thread of that conversation and puts her on cc. Her replies then join the same conversation. He could add the company's IT admin in the same way.

**Step 4: Daniel follows up.** Some time passes without an answer, and he considers opening a fresh request. That would create a duplicate needing re-triage and would usually slow things down. He replies in the existing thread instead, which returns it to the queue with all earlier messages intact.